Suppose a listing lacks a size attribute while its description states the size: that stated size can fill the field. Suppose instead that neither the record nor the operator's words in this conversation give the value. A guess based on what is typical for that kind of product counts as a fabrication, so the field stays blank or becomes a one-line question, and the remaining fix is proposed straight away. Anthropic's anthropics/commerce-agents repository sets these rules for Claude in the merchant agent's catalog-listings skill, where the operator is the staff member directing the work.